**How do I authenticate the Update RBAC Group request?**

*I was about to put my key in the JSON next to the new name. Where does it really go, and what format is the body?*

The key belongs in a header. Anthropic's curl example for the Claude API's beta Update RBAC Group endpoint (`POST /v1/organizations/rbac_groups/{rbac_group_id}`) passes it as a bearer token and declares the body as JSON:

```bash
-H "Authorization: Bearer $ANTHROPIC_API_KEY"
-H 'Content-Type: application/json'
```

The JSON body has only one parameter, `name`, as in `{"name": "Engineering"}`. Your organization must be a Claude Enterprise organization to use the endpoint, and groups provisioned by an identity provider (source type `"scim"`) cannot be modified through it.